**Turning off connector calls for a whole organization**

When a viewer in your organization has connected the right MCP connector and approved access, yet a page published from Claude Code still shows blank live sections, connector calls may be switched off organization-wide. That decision belongs to an Owner, who makes it in admin settings with the **Enable artifact connectors** toggle. It governs connector-backed artifacts, the claude.ai pages that fetch current data when opened, a capability of Claude Code v2.1.209 and later on Pro, Max, Ultra, Team, and Enterprise plans.